**I'm writing a parser before I have Enterprise credentials to test with. What does a successful response from setting a plugin's installation setting look like?**

A 200 from the Claude Plugins API's Set Plugin Installation Setting endpoint (`POST /v1/organizations/plugins/{plugin_id}/installation_settings/{target}`, Claude Enterprise only) looks like this example:

```json
{
  "created_at": "2026-03-14T09:26:53.589793Z",
  "installation_preference": "auto_install",
  "plugin_id": "plugin_01JyHfbRkZvD1gW7oTqXc3Ne",
  "target": {
    "type": "organization"
  },
  "type": "plugin_installation_setting",
  "updated_at": "2026-03-14T09:26:53.589793Z"
}
```

It carries two timestamps, `created_at` and `updated_at`, along with `installation_preference`, `plugin_id` and a `type` of `"plugin_installation_setting"`. Note that `target` comes back as an object, such as `{"type": "organization"}`, even though it is a plain string in the request path.